Store it, send it back, and never look inside: that is the handling rule for the value that lets a client resume reading activities from Claude Platform's Compliance API. A pipeline should not try to extract a timestamp, a position or any other meaning from it. These values are the Activity Feed's cursors, which are opaque strings that a client persists from one response, supplies on the following request, and must not parse.